Context files, skills, LLMs and usage analytics each appear in the tool names of one Claude marketplace plugin. Two names refer to context files, `listContextFiles` and `getContextFile`. The remaining three are `listSkills`, `listLlms` and `queryUsageAnalytics`. These five tools belong to Omni Analytics, the plugin that connects business questions asked in Claude with Omni's semantic model.